# Questions and answers about the Commercial Counsel plugin

These questions concern the Commercial Counsel plugin (`commercial-legal`), which Anthropic publishes in its claude-for-legal GitHub repository for in-house commercial contracts work.

**Which commands does a new user run first?**
The quick start names three. `/commercial-legal:cold-start-interview` gets the user interviewed, `/commercial-legal:review` followed by a file name reviews a contract, and `/commercial-legal:renewal-tracker` shows what is renewing.

**How many skills does the plugin have?**
Its `skills/` folder holds eleven: cold-start-interview, review, review-proposals, vendor-agreement-review, nda-review, saas-msa-review, renewal-tracker, escalation-flagger, amendment-history, matter-workspace and stakeholder-summary. The renewal-tracker skill includes the file `references/renewal-register.yaml`.

**Can someone who is not a lawyer use it on an NDA?**
Yes. Triage of non-disclosure agreements is designed for self-serve use by non-lawyers. When the result is GREEN, the meaning is "route to signature." The triage does not negotiate.

**Is the team stuck with whatever the first interview recorded?**
No. The interview writes a practice profile, a `CLAUDE.md` document describing the team, and that profile improves with use. When an output used a default that ought to be tuned, the skill says so. When the team's practice diverges from its playbook of contract positions, the `playbook-monitor` agent proposes updates.

**How does a user change the profile?**
There are three routes. The user can tell a skill to record a new position, open the `CLAUDE.md` file and edit it directly, or run setup again.